**`Anthropic.Models.Beta.Models` (C#) and `com.anthropic.models.beta.models` (Java)**

`Anthropic.Models.Beta.Models` in the Claude C# SDK and `com.anthropic.models.beta.models` in the Java SDK contain the `ModelRetrieveParams` and `ModelListParams` classes that the beta Models methods accept. On API version `2026-10-21`, the same-named classes in `Anthropic.Models.Models` and `com.anthropic.models.models` have lost their betas members, so beta headers require the beta versions.

```csharp
using Anthropic.Models.Beta.Models;

var page = await client.Beta.Models.List(new ModelListParams { Betas = [beta] });
```

```java
import com.anthropic.models.beta.models.ModelListPage;
import com.anthropic.models.beta.models.ModelListParams;

ModelListPage page = client.beta().models().list(ModelListParams.builder()
    .addBeta(beta)
    .build());
```